**Worked example: studying trials and competitors with AdisInsight**

Consider an analyst who wants to learn which clinical trials exist for a given condition and how the companies in that field compare. AdisInsight, a connector in the Claude marketplace on claude.com, supplies pharmaceutical drug and clinical trial intelligence for this kind of question and is powered by Springer Nature.

1. **Install the connector.** The analyst opens the AdisInsight listing and follows its "Add to Claude" link.

2. **Find the trials.** AdisInsight lets users find clinical trials by five criteria: compound, sponsor, indication, phase and status. The analyst begins with the indication, which is the condition under study, and asks Claude for trials that match it. A follow-up request might name a phase and a status. To look at one drug or one organization, the analyst would ask by compound or by sponsor instead.

3. **Compare the companies.** The connector supports analyzing competitive landscapes by company portfolios, so the analyst asks Claude to look at the field through what each company holds.

4. **Chart the results.** AdisInsight can generate interactive charts of two things: pipeline distributions and trial landscapes. A pipeline is a set of drugs under development. Because this question began with trials, the analyst requests a chart of the trial landscape first, and then a chart of the pipeline distribution to view the drugs.